**Send-to-user tool (async tool calls, Claude API)**

A send-to-user tool is a tool that an application gives Claude for sending the user a message. It is useful when the application has to show a report that Claude writes on one async tool call before using the `wait` tool for another. Setup has two parts:

- Declare the tool in `tools` on the first request, the same way as the wait tool.
- Instruct Claude in the system prompt to use the tool for such reports, and to answer in ordinary text whenever no call is running.